**The `anthropic-version` header on Delete Spend Limit**

`anthropic-version` is a request header that the Claude API's beta Delete Spend Limit endpoint (`DELETE /v1/organizations/spend_limits/{spend_limit_id}`) accepts. Its type is string, and it is optional for this endpoint. The API reference's example request for deleting a spend limit includes it with the value `2026-10-21`, passed to curl with the `-H` flag:

```bash
curl https://api.anthropic.com/v1/organizations/spend_limits/$SPEND_LIMIT_ID \
    -X DELETE \
    -H 'anthropic-version: 2026-10-21' \
    -H "Authorization: Bearer $ANTHROPIC_API_KEY"
```